**P-256 and RSA keys published for Claude ID tokens**

P-256 elliptic curve keys serve ES256, and RSA keys serve RS256, in the key set at `jwks_uri` for signing in with Claude (Beta Service). Every key in the set carries a `kid` and an `alg`. The header of an ID token states the `kid` and `alg` of the key that signed it, and an app uses those two values to select the key.